**Loosening the default didn't enable Teams posting**

Noor administers Claude for a design agency that has used its Microsoft integration since spring 2026. To let Claude post in channels, she relaxed the overall restriction, yet posting still doesn't work.

If a Teams write tool in Claude's Microsoft 365 connector is blocked by default, setting the connector's default restriction to No restriction doesn't turn it on. The tool needs its own setting.

In organizations that added the connector before the Teams write tools launched in September 2026, admins can set each Teams write tool individually. Noor goes to Organization settings > Connectors, opens "Microsoft 365", and chooses a setting for `teams_send_channel_message`, the tool that posts or replies in a channel. She can decide separately on `teams_reply_channel_message`, `teams_send_chat_message` and `teams_create_chat`.